The skill-development skill in the plugin-dev plugin sets a writing style for Claude Code plugin skills: imperative/infinitive form, meaning verb-first instructions, and not second person. It asks for objective, instructional language. "To accomplish X, do Y" is the preferred pattern, in place of "You should do X" or "If you need to do X". The reason it gives is that this style maintains consistency and clarity for AI consumption.